Which organism should produce a small designed binder? If the sequence has no cysteines, does not need to be glycosylated and weighs less than 15 kDa, the starting assumption is expression in the cytoplasm of E. coli. Any feature that counts against that choice should be recorded alongside it. This host rule belongs to the manufacturability part of the developability checks that Claude follows in Binder Gauntlet, the binder design skill published in anthropics/life-sciences.